An administrator who wants to stop every write to `/v1/organizations/workspaces` on Claude Platform on AWS cannot rely on denying `aws-external-anthropic:Delete*` in IAM. Hard deletion is not supported for workspaces. Archiving is supported, and that wildcard does not match the archive action, so the deny has no effect on it. The full set to deny is `CreateWorkspace`, `UpdateWorkspace`, and `ArchiveWorkspace`.